The Model Safety Bug Bounty Program, which Anthropic runs through HackerOne, has three key objectives. The first is to identify universal jailbreaks, meaning techniques that reliably elicit policy-violating responses whatever the input prompt, in Anthropic's deployed systems with ASL-3 protections. The second is to provide continuous assessment of how effective Anthropic's safeguards are. The third is to test whether Anthropic's monitoring systems are able to detect vulnerabilities.